`/tmp`, like any location outside `$OUTPUT_DIR`, is a place where the Claude API's code execution tool can write files without returning them. `$OUTPUT_DIR` is the per-command directory whose top-level files are captured. A file saved elsewhere gets no `file_id`, yet it stays in the container. To retrieve it, send a new request with the earlier container's `id` in the top-level `container` parameter and ask Claude to copy the file into `$OUTPUT_DIR`. This works only while the container hasn't expired.